Rewriting a Slack message in a thread where Claude is working changes what the channel displays, but the original wording remains in what Anthropic stores. The old text and the new text both enter the transcript of the session, because every edit sends Claude a note containing the before and after versions. That is how Claude Tag handles edited messages.